**I'm an Owner staring at the Certificates list for our MCP tunnel. What's my rule for picking which entry to revoke?**

Work from a list of the certificate authorities (CAs) in use across the tunnel's installs. On the Claude Enterprise tunnel's page, compare that list with the entries under **Certificates** that aren't already revoked. Revoke an entry only if it's absent from the list. When each one appears on the list, revoke nothing.

A mistake takes effect at once: any install still using a revoked CA sees its requests fail immediately, and they keep failing until an Owner adds the CA again or it gets replaced. Also wait until no CA replacement is under way and the installs pass a tool call test on the CA that stays. Research preview tunnels need release 3.0.0 or later.